# Porting note: thinking-binding fields in the Java, PHP, C# and Go SDKs

Teams moving a Claude compaction pipeline from Python to another Claude SDK need to translate three identifiers. They belong to preserved thinking, in which a model checks sent-back thinking blocks against the conversation that produced them (the prefix check).

| Python | Java, PHP | C#, Go |
| --- | --- | --- |
| `block_binding` | `blockBinding` | `BlockBinding` |
| `prefix_mismatch_behavior` | `prefixMismatchBehavior` | `PrefixMismatchBehavior` |
| `input_transformations` | `inputTransformations` | `InputTransformations` |

The first two are request settings under `thinking`. The third is an array on the response.

**Carry over both beta headers.** Compaction with preserved thinking is in beta. The mismatch setting depends on `thinking-binding-controls-2026-08-01`, and a pipeline that compacts sends it alongside `compact-2026-09-04`.

**Port the response inspection as well as the setting.** A production service can choose `"drop_block"` so that a request succeeds even when a condition for kept thinking is broken. Kept turns are the turns that follow the compaction block. Each discarded block appears in the response array with `reason: "prefix_binding_mismatch"`. When an entry's `path` points inside a kept turn, a condition failed for that turn's thinking. A Go service reads these entries from `InputTransformations`, and a PHP service reads them from `inputTransformations`.

**Check the thinking type if the port also changes models.** For Claude Sonnet 5.5 and Claude Haiku 5.5, the binding object works only together with `thinking: {"type": "adaptive"}`. A service that uses a different thinking setting on either model has two choices: guarantee that all conditions for kept thinking hold, or strip the `thinking` and `redacted_thinking` blocks out of the kept turns before sending them.